**I keep retyping the same instruction in every new Slack thread with Claude. Is there somewhere it can stick?**

Yes, channel memory. In Claude Tag, each Slack thread is a separate session, so an instruction meant to last beyond one thread needs a home outside it. Channel memory is that home: the instructions Claude keeps for one Slack channel and reads in every session there. You add to it by telling Claude to remember something:

```text
@Claude remember for this channel: reports go out as tables
```

Sessions in that channel then read the instruction without you repeating it. Channel memory belongs to the one channel. Conventions that belong to a repository go in `CLAUDE.md` instead.